Prompt caching makes long-form material practical inside a Claude prompt. You can include complete content, images too, without increasing response latency. Embedding entire books, papers, documentation, or podcast transcripts turns that knowledge base into something users can ask questions about. Coding assistants use the same approach: keeping relevant sections of a code base, or a summarized version of it, in the prompt improves auto-complete and code base Q&A.